**What the `cma-sandboxes` sandbox image contains**

`cma-sandboxes` is the Helm chart that Anthropic publishes for Claude Managed Agents (beta) to run one self-hosted sandbox per session on your own Kubernetes cluster. Its published sandbox image is Alpine Linux and comes with `bash`, `curl`, `jq`, and the `ant` CLI. The chart starts that image as a non-root user on a read-only root filesystem. As a result, an agent has no way to install packages while a session is running.